A user who wants a digest of several Slack channels can type the names separated by commas, with or without a leading `#` and with spaces around them. Claude is instructed to split the list into single names and to remove any leading `#` and whitespace from every one. This handling of `$ARGUMENTS`, the placeholder that holds the user's list, is the opening step of the `channel-digest` command in the partner-built Slack plugin, published in the GitHub repository anthropics/knowledge-work-plugins.